**Design note: the two breaking changes in MCP SEP-2322**

*Subject.* SEP-2322, "Multi Round-Trip Requests," a Model Context Protocol (MCP) proposal on the Standards Track. It was created on 2026-02-03 and its status is Final.

*Background.* A server-initiated request is one that an MCP server sends to the client, such as Elicitation, Sampling or ListRoots. SEP-2322 deals with how such a request is handled in the context of a request that the client started, such as a tool call.

*Breaking change 1: the mechanism.* Multi Round-Trip Requests replaces the earlier approach to sending server-initiated requests. The proposal presents it as a replacement and labels it a breaking change.

*Breaking change 2: the scope.* The proposal also specifies the subset of client requests on which a server can send a server-initiated request. That scope is reduced compared with the spec at the time, which makes it a second, separate break.

*Rationale.* The authors argued that breaking compatibility was necessary. Adoption of Elicitation, Sampling and ListRoots was very low or blocked for many remote MCP servers and server-hosted clients. The cause they identified was the operational complexity of supporting SSE (Server-Sent Events) streams and server-side state.

*Consequences for maintainers.* A server or client written against the earlier approach has two things to check: how it sends or handles server-initiated requests, and which client requests those server-initiated requests are attached to.

*Caveat.* The finalized SEP is kept as a historical record of the accepted design and does not reflect protocol changes made after finalization. It explains why the change was made, while the current MCP specification and its changelog are the authority on what an implementation must do.